In a Claude Messages API stream, `message_delta` updates the message as a whole rather than any one content block. Two things arrive in it: `stop_reason`, which says why the response ended, and usage information. Over raw HTTP, where the stream is delivered as Server-Sent Events, `stop_reason` appears under `delta` while `usage` sits next to it.

```
event: message_delta
data: {"type":"message_delta","delta":{"stop_reason":"end_turn"},"usage":{"output_tokens":12}}
```